Four pieces of advice came out of one company's work on an agent that builds other agents. Teams should treat reaching production as the easy part, work out which parts of their agent need deterministic behavior, concentrate on their unique advantages, and dogfood their own products by running them in-house. This list belongs to the team at Cresta, the customer experience AI company, which drew it from building Conductor on the Claude Agent SDK and shared it in an Anthropic article of October 5, 2026.